Most icons in a birdwatching journal web app turn white in its dark theme, so the developer plans to do the same to the small mark inside "Link your Claude identity" and to reuse one gray for the outline in both themes.

Both plans conflict with the Claude button's fixed colors in Claude Platform OAuth (beta: it can change and might not suit production). The logo is `#D97757` on the light button and on the dark one, and the button's CSS sets it with this rule:

```css
.claude-button path {
  fill: #D97757;
  stroke: none;
}
```

The border is the part that differs. It is 1 pixel and solid in both versions, colored `#87867F` on the light button and `#73726C` on the dark button. Adding the `claude-button-dark` class beside `claude-button` switches the border color and leaves the logo alone.